A graduate researcher studying open-source security wants to track how many flaws Anthropic's AI has uncovered and passed along to the people who maintain the code. A single number in an old blog post will not do, since she plans to check again over time.

Anthropic's coordinated vulnerability disclosure dashboard, listed with the date May 22, 2026, serves that purpose. It is a running count of the vulnerabilities Anthropic has found with Claude and reported to open-source maintainers. The dashboard also includes identifier records and a disclosure ledger, so it offers more than a total. Because the count is a running one, she should record the day she read any figure. She should also state its scope: vulnerabilities found with Claude and reported to maintainers of open-source software.